# What the MCP Registry Is and What It Stores

The MCP Registry is the official centralized metadata repository for publicly accessible Model Context Protocol (MCP) servers. Major trusted contributors to the MCP ecosystem back it, among them Anthropic, GitHub, PulseMCP, and Microsoft. The registry is currently in preview, which means that breaking changes or data resets may occur before general availability. Issues are reported at github.com/modelcontextprotocol/registry/issues.

## Four services

1. Server creators get a single place to publish metadata about their servers.
2. Namespaces are managed through DNS verification.
3. MCP clients and aggregators get a REST API for discovering available servers.
4. Installation and configuration information is standardized.

## The metadata format

Server metadata is kept in a standardized format called `server.json`. It holds four kinds of information:

| Kind of information | Examples |
|---|---|
| The server's unique name | `io.github.user/server-name` |
| Where to locate the server | npm package name, remote server URL |
| Execution instructions | command-line args, env vars |
| Other discovery data | description, server capabilities |

## Metadata and packages

The word "metadata" marks the boundary between the MCP Registry and a package registry. Package registries such as npm, PyPI, and Docker Hub host the packages themselves, with their code and binaries. The MCP Registry hosts metadata that points to those packages.

Consider a package named `weather-mcp` that is hosted on npm. Metadata in the MCP Registry could map the "weather v1.2.0" server to `npm:weather-mcp`. The code stays on npm, and the MCP Registry entry records which package corresponds to that server and version.